# Troubleshooting: an archive call for a vault credential on Google Cloud

**Situation.** A request meant to archive a vault credential through the Claude API's beta endpoint on Google Cloud (Anthropic managed) does not return the expected 200 response. Compare it with Anthropic's example request:

```bash
curl https://claude.googleapis.com/v1/projects/$ANTHROPIC_GOOGLE_CLOUD_PROJECT/locations/global/workspaces/$ANTHROPIC_GOOGLE_CLOUD_WORKSPACE_ID/invoke/v1/vaults/$VAULT_ID/credentials/$CREDENTIAL_ID/archive \
    -X POST \
    -H 'Content-Length: 0' \
    -H 'anthropic-version: 2026-10-21' \
    -H 'anthropic-beta: managed-agents-2026-04-01' \
    -H "Authorization: Bearer $(gcloud auth application-default print-access-token)"
```

**Check the method and the end of the path.** Archiving is a `POST`, and the operation's own path is `/v1/vaults/{vault_id}/credentials/{credential_id}/archive`. Confirm that the final `/archive` segment is present and that the vault identifier comes before the credential identifier.

**Check the start of the URL.** On Google Cloud the host is `claude.googleapis.com`. The project and the workspace ID sit inside the URL, in the form `/v1/projects/…/locations/global/workspaces/…/invoke`, ahead of the operation's path. As a result `/v1/` appears twice in a correct URL. Make sure that `ANTHROPIC_GOOGLE_CLOUD_PROJECT` and `ANTHROPIC_GOOGLE_CLOUD_WORKSPACE_ID` are set in the shell.

**Check the token.** The `Authorization` header holds a bearer token printed by `gcloud auth application-default print-access-token`. A command copied from the `api.anthropic.com` example would have `$ANTHROPIC_API_KEY` in that position.

**Check the remaining headers.** The example sends `Content-Length: 0`, `anthropic-version: 2026-10-21` and `anthropic-beta: managed-agents-2026-04-01`. Look for a missing line or a mistyped date in either of the last two values.